`phone:master`, the classic Zoom OAuth scope for viewing and managing sub accounts' Zoom Phone information, covers phone-number management. Its associated APIs include Create phone numbers, Activate phone numbers, Unassign a phone number, Delete a phone number, Delete unassigned phone numbers and Get ported numbers details. Peering numbers are covered by List peering phone numbers, Update peering phone numbers and Remove peering phone numbers. The list appears in the Zoom plugin's `classic-scopes.md` in Anthropic's knowledge-work-plugins repository.